A developer who contributes work to Anthropic's k12-teacher-skills project may wonder whether signing the required agreement limits reuse of that work elsewhere. The text says it does not: "It does not change your rights to use your own Contributions for any other purpose." It also presents itself as protecting three parties, namely the Contributor, Anthropic, and Anthropic's users. Both statements appear in version 2.2 of the project's Individual Contributor License Agreement.